A test ticket labeled `Refund/Exchange` scores as a hit when the intent pulled from Claude's response is also `Refund/Exchange`, ignoring whitespace at either end. If Claude's intent is `Order Tracking`, it scores as a miss, whatever the accompanying summary says, because the summary isn't compared. That is the rule Anthropic's Python evaluation of ticket routing applies to the test case's `actual_intent` and the extracted `intent`, and it saves the outcome in a variable named `correct`:

```python
correct = actual_intent.strip() == intent.strip()
```